A coordinator agent that delegates a task gets the resulting report in one of its later turns, separate from the moment it handed the work off. The handoff itself comes back right away, without the subagent's findings. That timing describes subagent spawning in the multiagent sessions of Claude Managed Agents, which are in beta.